**Identity in the reference merchant-mcp-server**

The reference merchant-mcp-server in Anthropic's anthropics/commerce-agents repository acts for one store and one operator. Two environment variables set them: `MERCHANT_MCP_MERCHANT_ID` names the store, and `MERCHANT_MCP_OPERATOR` names the operator. The operator value has a lasting role, since it is what the ledger of changes stamps on every change that passes through the server.